Version v1.x of the Anthropic TypeScript SDK, distributed as `@anthropic-ai/sdk`, is one part of the server side of Anthropic's example app for chatting about financial data. Next.js API Routes and the Edge Runtime make up the other two parts. Together these three form the backend of the Claude Financial Data Analyst quickstart, as given in its README's technology stack.